Locating relevant articles and reading one in full are different jobs, and a single Claude Messages API request can cover both. Asked to research a topic, `claude-opus-5-6` begins by gathering candidates and choosing the ones that look most promising. It then pulls in their complete content and delivers an in-depth, cited analysis, given `"citations": {"enabled": True}` on the fetch tool in Python. Gathering is the task of the web search tool (`web_search`); full retrieval is the task of the web fetch tool (`web_fetch`).